**I keep hearing that hooking an agent up to GitHub over MCP is "just one setting". What's the full list for Claude Managed Agents in Ruby?**

Count three pieces, spread over two calls. The agent declares the MCP (Model Context Protocol) server and adds a toolset that names it. The session then attaches a vault, the store that holds the server's credentials.

```ruby
agent = client.beta.agents.create(
  name: "Repo Helper",
  model: :"claude-opus-5-6",
  mcp_servers: [{type: "url", name: "github", url: "https://api.githubcopilot.com/mcp/"}],
  tools: [{type: "mcp_toolset", mcp_server_name: "github"}]
)

session = client.beta.sessions.create(
  agent: agent.id,
  environment_id: environment.id,
  async_tools: {type: "enabled"},
  vault_ids: [vault.id]
)
```

Notice that the `mcp_servers` entry has only a type, a name and a URL. No auth belongs there; the GitHub credential goes in the vault. Create the agent once during setup and reuse its stored ID for each session.